An Admin API key is unable to call Claude. Its scope on Claude Platform is the set of APIs that manage and report on an organization, with the Admin API and the Compliance API as examples. An administrator who already holds one can't reuse it to send a message through the Messages API. Code that sends messages with a key needs a Developer API key, the kind made for APIs that call Claude.